One GitHub issue collects everything that a weekly upkeep run turns up, under the instructions in a Claude Code Action example prompt. A second reporting channel depends on a condition: when critical security issues are discovered, Claude is also told to leave comments on open PRs. Both directions belong to the "Scheduled Repository Maintenance" workflow described in the solutions guide of the anthropics/claude-code-action repository.